**One helper function in my exporter fetches both Claude chats and remote sessions. Can it share a single setting for the size of connector file text?**

It needs a branch, because the Compliance API (Claude Enterprise organizations) uses a different parameter and unit for each. The text in question is the `[Text from file ...]` entries that appear in tool results when, in some organizations, Claude passes connector text through a file.

- Remote session transcripts cut each entry to 10,000 bytes by default. Pass `tool_result_max_bytes=-1` to get more.
- Chat messages default to 10,000 characters, and the parameter is `tool_result_max_chars`.

Have the helper choose the parameter name by endpoint, and keep in mind that one default counts bytes while the other counts characters.